**Multi-block messages in Claude's Messages API**

A multi-block message is an assistant message whose `content` list holds more than one block. Claude can return one when it decides to use a tool, that is, a function the developer described in the request's `tools` parameter. The blocks carry both text and tool usage information. This differs from a text-only response, which contains a single text block. The Claude Academy course on Claude with Google Cloud's Vertex AI treats this structure as a significant change for code written around simple text replies.